A supervising analyst is checking a long draft with dozens of exhibits. Some have numbers and no titles, some restart at one in each chapter, and several never say where the data came from. He wants a short checklist he can apply to every exhibit.

The report template of the initiating-coverage skill, in the equity-research plugin of Anthropic's anthropics/financial-services repository, gives three required elements for every chart or table:

1. Sequential numbering: Figure 1, Figure 2, Figure 3 and so on, continuing through the entire report.
2. A descriptive title.
3. A source line, which credits the data and is always at the bottom.

The template shows the three together:

```
Figure X - [Descriptive Title]
[Chart/Table/Graph content]
Source: Company data, [Firm Name] estimates.
```

Under this rule, numbering that restarts with each chapter has to be redone as one running sequence.